The Zoho Billing MCP connector is able to create, update and manage billing operations and records. Its Claude marketplace listing attaches a condition to these abilities, stating that they apply "with the required permissions." The connector is the means by which AI assistants interact with billing and subscription data in natural language, and its ability to make such changes depends on holding those permissions.